**When an issuer and a workspace don't line up**

Suppose two customer workspaces in a developer's product both trust the same issuer, and Claude presents a signed identity assertion from it with nothing that selects one of them. The connector's authorization server must refuse it. Refusal is also required when the assertion points to a workspace that never registered its issuer, even if the issuer is registered elsewhere. The issuer appears in `iss`, and the value that selects the workspace is `aud_tenant`. Both cases get tested before launching Enterprise Managed Auth, available on Claude Team and Enterprise plans.